Cohere's `rerank-english-v3.0` is the reranking model in the Claude Cookbook guide "Enhancing RAG with contextual retrieval" (September 13, 2024). It does the middle step of a three-step pipeline. First, the vector database over-retrieves 10x more results than needed, such as 100 chunks when 10 are wanted. Second, the model scores all of those candidates. Third, only the top-k highest-scoring results are returned. In the Python code below, `co` is a Cohere client and `documents` is built from `semantic_results`.

```python
semantic_results = db.search(query, k=k * 10)
rerank_response = co.rerank(
    model="rerank-english-v3.0", query=query, documents=documents, top_n=k
)
```